Bea built a throwaway prototype in a Claude project and wants the whole thing gone. Two of the pull requests it produced are still under review on GitHub, and she worries about losing them.

In Projects (public beta on Pro, Max, Ultra, Team and Enterprise), Claude starts a thread for each task. **Delete**, in the project's sidebar menu, removes the project along with its threads, its memory and its files, and turns off its scheduled tasks. Branches and pull requests that the threads pushed to GitHub aren't affected, so Bea's two pull requests stay where they are.

Deleting can't be undone. Before choosing it, Bea should be sure she needs nothing from the project's files or memory. If she may want the project again, **Archive** in the same menu hides it and lets her restore it later with **Unarchive**.